**Caching more than message text with Claude**

The content that repeats across Claude API calls is not always a paragraph typed by a user. It may be a set of tool definitions, a system prompt, an image, or the tool use and tool result blocks from an earlier turn. Prompt caching, which stores Claude's processing work for reuse in later requests, accommodates all of these: each one, like an ordinary text block, can carry the marker that ends the cached portion. That marker is a cache breakpoint, set through `cache_control` with `{"type": "ephemeral"}`.